**RFC 8414 in MCP authorization**

RFC 8414 is the specification for Authorization Server Metadata, and Model Context Protocol (MCP) authorization builds on it. In the OAuth 2.1 flow that MCP uses for HTTP-based transports, the MCP client requests this metadata from the authorization server, the service that authenticates users and issues tokens, and receives that server's endpoints and capabilities. The metadata should contain `code_challenge_methods_supported`, because some clients refuse to connect without it. OpenID Connect Discovery 1.0 serves as the alternative to RFC 8414.